When a freight brokerage's quoting assistant changes models mid-chat, its handoff code forwards only the shipper's last two messages and filters out the previous model's thinking blocks (the content blocks that carry its reasoning). The developer wrote the filter out of worry that one model would reject another's output.

For Messages API conversations that a router or fallback moves between Claude models, the guidance is to keep sending the whole history. The two Haiku directions show why the filter isn't needed. A switch from Claude Haiku 4.5 to Claude Haiku 5.5 keeps the conversation's reasoning, which the home-made filter would throw away. In a switch from Claude Haiku 5.5 to Claude Haiku 4.5, the API itself drops the blocks that Claude Haiku 4.5 can't read, without an error. The handoff should change `model` and pass along every entry in `messages`.